Editing a setting is only part of fixing a proxy error in a Claude Enterprise MCP tunnel, because you also have to apply the change. The errors themselves are found in the proxy's log. Helm deployments have one more place to look: errors raised while a new pod starts up are logged in that pod's `check` container.